**Q: I'm new to this, so bear with me. We already have a Compliance Access Key. Am I right that we can keep using it to pull transcripts of Cowork sessions started on web or mobile?**

That's right. According to Anthropic's August 3, 2026 announcement, the Compliance Access Key your organization already has works for retrieving transcripts of Cowork sessions started on claude.ai web or mobile through the Compliance API. The scope that applies is `read:compliance_user_data`. With that key and scope, you can list sessions with `GET /v1/compliance/apps/sessions/remote` and fetch one transcript with `GET /v1/compliance/apps/sessions/remote/{session_id}/messages`. Keep in mind that the capability was announced in beta and is for Claude Enterprise organizations.